**"Entry declares version ... but plugin.json says ..." in Claude Code**

The message `Entry declares version "<a>" but <path>/plugin.json says "<b>"` comes from `claude plugin validate`. It means a marketplace entry and the plugin's own `plugin.json` each set a version and the values differ. Outside validation the conflict is silent, because Claude Code simply prefers the value from `plugin.json`, and the number in the marketplace entry goes unused. Maintainers avoid the mismatch by setting `version` in only one of the two files.